**Reaching a feature without constructing it (Zoom Video SDK for Web)**

A developer who needs chat, recording or camera access in the Zoom Video SDK for Web does not build those objects. The path starts at the root `ZoomVideo` module and moves down a tree of objects until it arrives at the feature. This design is called a service locator pattern, the name given to it by the Zoom plugin's "Singleton Hierarchy: Navigation Guide" (video-sdk web skill, `partner-built/zoom-plugin` in anthropics/knowledge-work-plugins).

```js
const client = ZoomVideo.createClient();
const chatClient = client.getChatClient();
chatClient.send(message);
```